**Workspace, platform and reuse rules for `fallback_credit_token`**

A `fallback_credit_token`, the code in a refusal from Claude's beta Messages API that refunds the cache-miss cost of retrying on the fallback model, must be redeemed from the same workspace and the same platform as the refused request. A mismatch returns a 400. The rule holds for both retry forms, the same-body retry and the retry with an appended `assistant` message. Resending a token for an already-warm prefix is permitted, but it yields no additional credit.